**The `model` parameter of Create Agent**

`model` on Create Agent (`POST /v1/agents`, Claude Managed Agents, beta header value `managed-agents-2026-04-01`) takes one of two forms. The first is a model string such as `claude-opus-5-5`. The second is a `model_config` object, which gives additional control over how the model is used. That object requires `id`, the model that powers the agent, and may also include `effort`, `inference_geo` and `speed`.

```json
{"model": "claude-opus-5-5"}
```

```json
{"model": {"id": "claude-opus-5-5", "effort": "high"}}
```